**How Claude Opus 4.7 compares on click precision**

Claude Opus 4.7 clicks about as precisely as Claude Sonnet 4.6 when both use `computer_20251124`, the beta computer use tool version sent with the `computer-use-2025-11-24` header. That narrows a gap seen with Claude Opus 4.6: Sonnet 4.6 is more mechanically precise at clicking than Opus 4.6 and holds up better when screenshots need heavy downscaling. Opus 4.7 also has a higher resolution limit, accepting up to 2,576 pixels on the long edge against 1,568 for earlier models, so its screenshots require less downscaling.